**The `status` field and what it excludes**

`status` on a `tool_result` block reports the state of a tool call in the Claude Messages API's async tools feature, with values such as `"running"` and `"failed"`. A block that has it cannot also have `is_error`. Some SDK helpers set `is_error` on your behalf. For a result that needs `status`, skip such a helper and construct the block directly:

```json
{"type": "tool_result", "tool_use_id": "<id of the call>", "content": "Missing input: package", "status": "failed"}
```